A research technician inherited a workstation from a colleague who left, and he cannot tell which outside databases are actually working and which were never finished.

The second step of the `start` skill in Anthropic's bio-research plugin (repository anthropics/knowledge-work-plugins) addresses this. It tells Claude to test which MCP servers are connected, MCP servers being the plugin's data sources and tools, and it specifies the method: list the available tools. Claude is then told to sort the results into three groups, "Literature & Data Sources", "Drug Discovery & Clinical" and "Visualization & AI", and to report which servers are connected and which are not yet set up. The technician ends up with a grouped status report showing both what he can use now and what still needs setup.